**Q: Is there a simple rule for what to swap in when a Claude model has been retired, or must I look up each one?**

One successor per family covers it. Retired Opus models go to Claude Opus 5.6, retired Sonnet models to Claude Sonnet 5.6, and retired Haiku models to Claude Haiku 5.5.

| Retired | Suggested model ID |
|---|---|
| Opus 4, Opus 4.1 | `claude-opus-5-6` |
| Sonnet 3.5, 3.7, 4 | `claude-sonnet-5-6` |
| Haiku 3, Haiku 3.5 | `claude-haiku-5-5` |

Watch the Haiku row, which ends in `5-5` while the other two end in `5-6`. The retired status applies to the Claude API, Claude Platform on AWS, Claude Models on Google Cloud (Anthropic managed) and Microsoft Foundry. Schedules on Amazon Bedrock and Claude Models on Google Cloud (Google managed) are set by those platforms.